A developer's Claude Code mod, a plugin that draws its own interface, asks "Overwrite the saved layout?" in the strip above the prompt and waits. One colleague reports never seeing the question, even after running `/clear` to start fresh.

That strip is the band, and in the terminal the user can collapse it to one dim row. The colleague had done so. A collapsed band stays collapsed until the user expands it, and `/clear` doesn't reset it. It is expanded again the next time Claude Code starts. The colleague can expand it sooner with Ctrl+X then Ctrl+A.

The developer can't fix this by forcing the band open, because a mod can't expand it. The band shouldn't be the only place a mod shows something the user has to answer, so she should show the question somewhere else as well, such as a pane.